Two browser windows run side by side in a sheet-music finder, and each numbers its tabs from `tab-1` and marks its own front tab as active. Merging both lists into one report for Claude earns an `invalid_request_error`.

The report is the `browser_state` block of the browser use tool (`browser_toolset_20260801`), and the Claude API checks that it agrees with itself. Every `tab_id` must be unique. A non-empty `tabs` list needs exactly one entry with `active: true`. A `tab_opened` change must name a `tab_id` present in `tabs`. Fields must stay within their limits; a download entry's `url`, for instance, allows at most 4,096 characters.

```json
{
  "type": "browser_state",
  "tabs": [
    { "tab_id": "tab-1", "title": "Documentation", "url": "https://example.com/docs", "active": true },
    { "tab_id": "tab-2", "title": "Pricing", "url": "https://example.com/pricing" }
  ],
  "state_changes": [{ "type": "tab_opened", "tab_id": "tab-2" }]
}
```

The developer assigns identifiers across both windows and marks a single tab active.